What If the Lookout Built This, a Claude marketplace plugin by Lex from SigmaStudioz, has a job that its listing states in two parts. It is meant to "find the early-warning signal before the damage lands," and it gives a plain-verdict review. The listing ties the review to a particular request: the user asks to have the Lookout take a look.